Greta, a QA engineer, wants one afternoon of work on Claude Opus 4.8 without editing any configuration. She uses Claude Code on Amazon Bedrock and first tried launching with `--model opus`.

An alias such as `opus` doesn't act as a pin. A specific version does:

```bash
claude --model us.anthropic.claude-opus-4-8
```

Starting a session on a specific Sonnet or Opus version makes Claude Code pin the matching alias, here `opus`, to that version for the session. Claude Code also skips the startup check, its launch-time test of model access, for the default that her model replaces.

Two exceptions matter. If Greta had already pinned the alias, for instance with `ANTHROPIC_DEFAULT_OPUS_MODEL`, it would keep that version. A model ID that Claude Code doesn't recognize, such as an application inference profile ARN, doesn't act as a pin either.